**Q: My hint tag is well formed and I'm in an interactive Claude Code session, but no install prompt shows up. Does Claude Code check the plugin itself before asking?**

It does. Claude Code reads the `value` attribute of the `<claude-code-hint />` tag, which is the plugin identifier in `name@marketplace` form, and prompts only if three things hold:

1. It finds that plugin in its local copy of an official marketplace, such as `claude-plugins-official`. The community marketplace, `claude-community`, isn't official.
2. The plugin isn't already installed.
3. No policy blocks the plugin.

If you already have your own plugin installed on your test machine, that alone explains the silence. Separate session checks also apply, covering analytics, frequency limits, whether the user turned hints off, and whether the session is local and attended.